Which file goes to the Claude Console after a developer generates certificates for an MCP tunnel (Claude Platform, research preview)? It is the CA certificate, `data/ca.crt` in the quickstart. The developer controls that certificate authority, and it signs the server certificate with which the proxy terminates inner TLS. Uploading the file or pasting its contents both work, and doing so clears the tunnel's **Needs certificate** badge. The control for it is on the tunnel detail page and is labeled **Add certificate**.